A QA engineer adapting Anthropic's computer-use-best-practices quickstart, from the claude-quickstarts repository, wanted proof that repeated requests were reusing earlier work instead of being processed from scratch on each turn.

The demo's sampling loop, `loop.py`, marks two cache breakpoints. One sits on the system prompt. The other sits on the final tool-result block of the most recent user turn. Both use this marker:

```
cache_control: {"type": "ephemeral"}
```

On the following call, the API can serve everything up to that breakpoint from the prompt cache, which costs less than uncached input and has noticeably lower latency. How much less depends on the model, since cache-read pricing differs between models.

To check that it works, the engineer can read the `[usage]` line that the demo prints each turn. It shows `cache_read` next to `in`, so the hit rate can be watched as the run goes on.